**My Python service sometimes can't reach the Claude API. Which exception is that, and how do I find out what really went wrong underneath?**

The Anthropic Python SDK raises `APIConnectionError` when it can't reach the API. A request that times out raises `APITimeoutError`, which is a subclass of `APIConnectionError`, so a handler for the parent class catches timeouts as well. The underlying exception is stored in `__cause__`:

```python
import anthropic

client = anthropic.Anthropic()

try:
    client.messages.create(
        max_tokens=1024,
        messages=[{"role": "user", "content": "Hello, Claude"}],
        model="claude-opus-5-6",
    )
except anthropic.APITimeoutError as e:
    print("Timed out:", e.__cause__)
except anthropic.APIConnectionError as e:
    print("Unreachable:", e.__cause__)
```

The timeout handler comes first here so that the broader class doesn't catch it.